Clicking through settings for each Claude workspace has worn thin for the maintainer of a used-car listing tool, who wants a Python step that points a workspace at an activated Google Cloud Storage bucket.

The Admin API does this for customer-owned storage in Enterprise Frontier Safeguards (EFS, in beta). Call `POST /v1/organizations/workspaces/{workspace_id}` and set `inference_data_privacy.safeguards_storage`, the Claude Console's **Sealed Safety Data storage**, to type `external`. The ID is that of the External Storage, Anthropic's record of the bucket.

```python
client = anthropic.Anthropic()

workspace = client.beta.organization.workspaces.update(
    "wrkspc_01AbCdEfGhJkLmNpQrStUvWx",
    inference_data_privacy={
        "safeguards_storage": {
            "type": "external",
            "external_storage_id": "estrg_01SDCCSbTxrXDpWc1phhtcfK",
        },
        "human_review": {"type": "disabled"},
    },
    betas=["efs-2026-10-01"],
)
```

The bucket's status becomes `active`. The attach doesn't take effect right away, though, so confirm that objects arrive in the bucket before sending traffic that you need stored there.